`client.beta.organization.workspaces.rate_limits.list` and `client.beta.organization.rate_limits.list` are paginated, and have been since launch. These Python SDK methods of the Claude Admin API report rate limits for one workspace and for the whole Anthropic organization. Neither should be assumed to return everything in a single response. They are paged like the other Admin API list endpoints, which in Python means looping over the auto-fetching iterator (SDK releases from August 26, 2026 on).

```python
for entry in client.beta.organization.workspaces.rate_limits.list("wrkspc_..."):
    print(entry)
```